When a small business automates a process with AI, its planning has to cover more than choosing the task, describing it and testing it. The 4D Framework (Delegation, Description, Discernment, Diligence) adds a fourth dimension, and the Claude Academy course AI Fluency for Small Businesses has learners plan for three forms of it. Those forms are Creation Diligence, Deployment Diligence and Transparency Diligence.